Marta, a blind backend developer, installs Claude Code on a new laptop where NVDA is already running. She types `claude` and hears box-drawing characters and constant redraws, and she wonders why the tool didn't notice her software.

Claude Code has a screen reader mode that prints plain, labeled lines, but it doesn't turn on automatically when a screen reader is running. Marta has to opt in. For one session she runs `claude --ax-screen-reader`. For sessions started from one PowerShell window she sets the environment variable:

```powershell
$env:CLAUDE_AX_SCREEN_READER = "1"
```

To have it in every session on the machine, she adds this to her user settings file:

```json
{
  "axScreenReader": true
}
```

A project's `.claude/settings.json` or `.claude/settings.local.json` can't turn the mode on. With the user setting in place, the first line Claude Code prints is `[Screen Reader Mode: on via settings]`.